The `unauthorized_client` error can come back when your back end trades a customer's approval code for a connection and tokens in Linked billing, a Claude Platform OAuth beta. Its usual causes lie in how your app is set up: the app has no operator service account (the identity that your back end sends requests as), it has no default workspace, or the workspace is archived.